A chief operating officer likes what advanced AI could do for her company but hesitates at the oversight that comes with it. Philip Martin, Uber's Chief Information Security Officer, was asked what he would tell leaders who are hesitant about the monitoring that frontier models require. In the interview, which Anthropic published on October 13, 2026, he began with the case for going ahead. "AI adoption is a business imperative," he said, adding that it is coming whether people want it or not and will bring real benefits to businesses and people around the world. He then gave the other side: there is also real potential for harm, and the stakes rise as models get more capable and take on more complex, autonomous work. Martin went on to call for an insider threat program for AI models.